Three circumstances can keep a prompt or a Claude response around past the end of an API call that enforces tool schemas: the model has data retention requirements of its own, the law requires retention, or retention is needed to combat misuse. Outside those cases, neither the prompt nor the response is kept after the Claude API answers. That is the message retention policy for strict tool use, which developers switch on with `strict: true` in a tool definition.